**Q: I call `ZoomMtg.init()` on one line and `ZoomMtg.join()` on the next, so init is obviously done by the time join runs, right? Why does the Zoom Meeting SDK for Web say "Meeting not initialized"?**

That assumption is the bug. According to the troubleshooting guide in the Zoom plugin from Anthropic's knowledge-work-plugins repository, "Meeting not initialized" (Error 2) appears when `join()` is called before `init()` has completed, and placing it on the next line is too early. Move the join into the `success` callback of `init()`:

```javascript
// WRONG
ZoomMtg.init({ leaveUrl: '...' });
ZoomMtg.join({ ... }); // Too early!

// CORRECT
ZoomMtg.init({
  leaveUrl: '...',
  success: () => {
    ZoomMtg.join({ ... }); // Wait for success callback
  }
});
```